The head of finance at a hotel group had already automated a few isolated chores, such as copying invoice totals into a spreadsheet. A colleague proposed connecting AI across purchasing, approvals and payments, and she asked whether that was simply more of the same at higher cost.

Anthropic's 2026 State of AI Agents Report argues it is not. In the report's view, the shift from task automation (single steps) to process orchestration (agents handling multi-stage workflows, including ones that cross teams) is a fundamentally different use case with a different value proposition. The report says organizations that master multi-stage and cross-functional agent deployments can gain advantages in speed, consistency and scale that simple automation can't, and describes this as the point where AI moves from incremental efficiency gains to enabling new ways of working.